**Which model should write the test inputs?**

Elena, a startup's only backend developer, has decided to let Claude invent sample requests for checking her AWS coding prompt. Her script needs a model to call, and she is about to reuse the one she picked for the product without thinking about it.

The Claude Academy course "Claude with Amazon Bedrock" addresses this choice when it covers evaluation datasets, the input examples fed into a prompt to see how well it performs. For automatic generation of those test cases, the course says that a faster model like Haiku makes sense. The reason is volume: the job produces multiple test cases. Elena can follow that advice for her dataset-generation step. The advice concerns automatic generation only, and writing test cases by hand remains the other way to build a dataset.